**Q: Our `.env` had no `CMA_SANDBOX_WORKSPACE_KEEP` line until I added `=0` for a rollback of self-hosted Claude Managed Agents on Docker Compose. What value should go there now?**

None: delete the line from the running release's `.env`, since you added it. The default idle cleanup limit is 7 days. Had the line existed before, you'd restore the value that you recorded.

Make the change only on a release later than 0.17.x, and only once your usual idle limit has passed since any database restore. Copy the files that you want to keep beforehand, because sessions past the limit can lose their `/workspace` files within minutes. Wait until no session is running, then apply it from that release's Compose directory. This command stops running sandboxes:

```bash
docker compose up --build -d
```